# The Order of Discovery in the build-connector Skill

Anthropic's Small Business plugin includes a skill called build-connector. Its reference file `discovery.md` tells Claude how to look for a way to connect a tool that a business owner has named. The search runs in a fixed order, beginning with Claude native connectors, moving to Zapier connections, and then to a documented API. Claude is told to stop as soon as one stage produces a match. The file's reasoning is about time: most of the time something already exists, and finding it takes ten minutes against an hour of building.

Each stage has its own rule for what ends the search.

The first stage covers Claude native connectors and the MCP Registry, which is where Claude checks whether an MCP server for the tool exists in the open ecosystem. A match in either place is treated as the best outcome. Guiding the owner through connecting it is then the whole job, and Zapier is searched only when nothing turned up.

At the Zapier stage, being listed is not enough. The app has to offer the specific trigger or action that the use case needs. If the app is on Zapier but that one action is missing, the skill counts it as no match, and Claude is to say so plainly and go on to look for a documented API.

The API stage differs from the other two because it never ends the search. A vendor's documented API is context on what is technically possible, and the skill rules out hand-building against it. Whether an API is found or not, Claude is directed to continue to the next stage, a check for a scheduled export.